Kwame manages Windows and macOS laptops for an architecture practice that uses Microsoft Entra ID. He would rather staff not be sent to a browser when they sign in to Claude Desktop on 3P, which reaches Claude through Google Cloud's Agent Platform (formerly Vertex AI).

Because the identity provider is Entra ID, Workforce Identity sign-in can run through the OS identity broker on Windows and macOS instead of the system browser. Kwame makes two settings:

- Set `inferenceVertexWorkforceAuthFlow` to `broker`.
- Set the `issuer` in `inferenceVertexWorkforceOidc` to `https://login.microsoftonline.com/TENANT_ID/v2.0`, with his tenant ID in place of `TENANT_ID`. Broker sign-in requires this form.

With the broker, the desktop app needs no loopback redirect URI. The token exchange at `sts.googleapis.com`, where the ID token is traded for a Google Cloud access token, is unchanged.